A board-game shop's rules assistant mixes its own catalog functions with web lookups. The Python developer lets the SDK drive the conversation and wonders whether to wrap it in retry code for lookups that stop partway.

The piece driving the conversation is the tool runner, a beta feature of the Claude SDKs that executes tool functions when Claude requests them. The partway stop is `stop_reason: "pause_turn"`, which the Claude API returns when its server-side tool loop reaches the iteration limit. From `anthropic` 1.1.0 in Python and `@anthropic-ai/sdk` 0.121.0 in TypeScript, the runner resumes a paused turn by itself, so no wrapper is needed on those releases.

Every resume counts toward `max_iterations`, so the shop should set that limit with resumes in mind as well as catalog calls. Check the installed version first: earlier releases end the runner on a paused turn with no error.